**Change plan: federation rules for a summarizer and a batch job under Idira SWA**

*Goal.* Two Kubernetes workloads with Idira Secure Workload Access (SWA) identities need different Claude API access. Each exchanges a JWT-SVID, a short-lived JWT holding its SPIFFE ID, for an Anthropic access token through Workload Identity Federation. The summarizer uses a file kept by spiffe-helper. The batch job uses a token provider, a function that fetches the JWT-SVID from the SWA Agent.

*Accounts and rules.* Different access calls for separate resources, so each workload gets its own Anthropic service account and its own federation rule, one rule per account.

*Rule fields.* The summarizer's rule includes:

```json
{
  "match": {
    "subject_prefix": "spiffe://prod.example.com/k8s-nodegroup/ns/docs/sa/summarizer",
    "audience": "https://api.anthropic.com"
  },
  "token_lifetime_seconds": 600
}
```

`subject_prefix` holds the full SPIFFE ID; `*` is only for IDs in which some part changes. `token_lifetime_seconds` limits how long access tokens last. Omitting `audience` would not loosen the rule, which would still check for `https://api.anthropic.com`.

*Whose ID to match.* For the summarizer, SWA identifies spiffe-helper itself. For the batch job, the token provider steps take the place of running spiffe-helper, setting the file variables, calling the API, and checking the result. Its rule must match the job's own SPIFFE ID, which can differ from what spiffe-helper would have.

*Acceptance test for the summarizer.* From where the workload runs, use the Anthropic Python SDK:

```python
import anthropic

client = anthropic.Anthropic()
message = client.messages.create(
    model="claude-opus-5-6",
    max_tokens=1024,
    messages=[{"role": "user", "content": "Hello, Claude"}],
)
```

The change passes when Claude answers and the Claude Console's **Authentication events** tab records a successful exchange.